**Send feedback link under CMEK in Claude Science**

The **Send feedback** link belongs to the **Chat paused** card, which the Claude Science desktop app shows when Claude's safeguards pause a chat. In organizations that have customer-managed encryption keys (CMEK) enabled, the app hides this link, and Anthropic doesn't accept safety feedback from those organizations. The standalone app closed on December 16, 2026 (January 8, 2027 for Enterprise), and Claude Science is now in Claude.